# One Weekly Sweep Through Reg Monitor, Stage by Stage

This walk-through follows a default run of `reg-monitor`, the Claude Managed Agent template in Anthropic's claude-for-legal repository that converts regulatory feeds into a filtered digest.

**Setup.** The team has already deployed the agent:

```bash
export ANTHROPIC_API_KEY=sk-ant-...
export GDRIVE_MCP_URL=...
../../scripts/deploy-managed-agent.sh reg-monitor
```

**Trigger.** The run uses the first example in `steering-examples.json`, which is the default weekly sweep. The file's other two examples serve narrower purposes: a deep check on a specific development, and gap analysis on an item already flagged.

**Reading.** The `feed-reader` worker checks the feeds. Federal Register entries, agency RSS posts and paid feed alerts are all handled as untrusted input, and under the template's three-tier isolation no other worker touches them. Limited to `Read`, `Grep` and `WebFetch`, with no connectors, `feed-reader` returns length-capped, schema-validated JSON.

**Filtering.** Next, `materiality-filter` applies the deploying team's materiality threshold. It is pure computation over two inputs, the feed-reader's JSON and the regulatory-legal configuration on disk, and it has no MCP and no web access. It shares a tier with the orchestrator. That tier has `Read`, `Grep`, `Glob` and `Agent`, and only the orchestrator may use the gdrive connector.

**Gap check.** Items ranked always material get a quick comparison against the team's policy library.

**Writing.** Finally, `digest-writer`, the worker holding write access, produces a file named on the pattern `./out/reg-digest-<YYYY-MM-DD>.md`. It has `Read`, `Write` and `Edit`, uses no connectors, and does not touch untrusted documents. It also emits a `handoff_request` so that the digest can be delivered through Slack.